Whether a conversation happens in a mobile app, a desktop app, a browser, Slack or the CLI, a Claude Enterprise organization's security server rules on it through a single configuration. That holds for claude.ai, Claude Code, Cowork, Claude Tag, Claude for Microsoft 365, Claude in Chrome and the organization's other Claude products, because one Inference hook governs conversations in all of them. Uploads are a different matter. The beta file checks have less reach and leave out some uploads and some ways that content gets to Claude.